Graduate student Lucía has an animation from Claude Science in Claude that tracks six bacterial strains growing over two days. One fast-growing strain covers the others, and she is about to ask Claude to redraw everything without it.

A redraw isn't necessary. In Claude Science animations and interactive visualizations (charts, networks, 3D views, and maps), the names in the legend act as toggles. When Lucía selects a strain's name in the legend, that strain is hidden; selecting it again shows it. To follow a single strain, she hides the rest.

She does this in the viewer on a computer, since phones and tablets display a picture or text instead. The file includes the data it shows, so she checks it before sharing the chat or the single result.